When an agent keeps information from earlier instructions, several users can draw on it and finish tasks or jobs more quickly. In Asana, the feature that does this is called shared memory. It is a key part of the company's agents, which, according to Chief Product Officer Arnab Bose, "can be coached and trained as if they were a person on your team." Asana refers to these agents as AI teammates.